Adaeze has granted every IAM permission she can think of, yet one Google API keeps answering Claude's requests from Slack with 403. Other Google Cloud calls from the same channel succeed. She has been searching the connection's settings for a place to add an OAuth scope.

No such setting exists. A Google Cloud identity connected through Claude Tag's federated agent access always uses one OAuth scope:

```
https://www.googleapis.com/auth/cloud-platform
```

On Google Cloud APIs, IAM decides what the credential can do, so IAM grants are how Adaeze widens or narrows Claude's access there. An API that needs an OAuth scope of its own is different: it answers 403 whatever IAM allows. If her failing API is one of those, granting more IAM roles won't change the result.